**Requiring a question before each web fetch**

Some administrators want Claude to check with the user each time it is about to retrieve a web page. In Claude Desktop on third-party (3P), Web Fetch otherwise opens certain pages unasked, for example when an entry in the `allowedEgressHosts` egress allowlist names the page's host. To have Claude ask before every fetch, give `WebFetch` the value `"ask"` in the `builtinToolPolicy` key.